Babajide Appiah, a brand strategist, wants a moderated-style group discussion about two ad concepts and is checking whether a Claude connector has tools for each stage, from opening a session to reading what came out of it.

The august connector, which lets teams run full focus groups with digital twins of their users directly in Claude, lists five focus group tools:

```
create_focus_group
add_focus_group_stimuli
end_focus_group
get_focus_group_results
list_focus_groups
```

Going by their names, `create_focus_group` starts a group, `add_focus_group_stimuli` adds material for the group to react to, and `end_focus_group` closes it. `get_focus_group_results` retrieves the outcome, while `list_focus_groups` shows the groups that exist. The participants are august's twins, which its listing says are trained on a company's own data to respond as each user would. Babajide's ad concepts would be the stimuli.